# How to scaffold a new breakout in the agent-sdk-workshop repository

Anthropic's agent-sdk-workshop repository organizes its agents as breakouts, each an agent for one use case that workshop attendees run and improve. Breakouts already exist for chief-of-staff, customer-support, SRE and account intelligence. When the agent you want serves some other use case, you add a breakout of your own. These are the file-level steps, shown for a breakout named `my-agent`.

**Copy the template.**

```bash
cp -r extend/_template 02-breakouts/my-agent
```

The new folder holds `config.py`, `run.py` and `README.md`, which no breakout can do without, and a `data/` directory that is still empty.

**Fill `data/` with mock data.** The agent works on JSON files that you place there, and the files must match the tool categories that the agent will use. The expected shapes are laid out in `02-breakouts/freeform/data/README.md`. Borrowing is the quickest route: pick the existing breakout nearest to your idea and copy its files.

```bash
cp 02-breakouts/customer-support/data/*.json 02-breakouts/my-agent/data/
```

Treat the copied files as a starting point and edit their content until it describes your own scenario.

**Register the breakout.** Open `02-breakouts/README.md`, find the table titled "Pick a breakout", and add a row for the new agent.

**Run it.** The `workshop` script takes the `breakout` command followed by the breakout's name:

```bash
./workshop breakout my-agent
```

The name `my-agent` corresponds to the folder `02-breakouts/my-agent` that the first command created.